A bakery owner named Tobias wants to announce a weekend pastry special by email, but he is nervous about a message going out to the wrong people or before he has read it over.

The Poptin plugin for Claude, listed in the Claude marketplace as "Email Marketing & Pop Ups - Poptin", addresses both worries according to its listing. It lets users draft newsletters or promotional emails and choose an email template. Before anything leaves, users can preview exactly who can receive each campaign. The listing also says that the user approves each send or schedule.

For Tobias, the order is simple: he drafts the promotional email in Claude, picks a template, checks the preview of who can receive it, and then gives his approval to send it right away or to schedule it.